Lukas is preparing laptops for an internal workshop on document search with Claude. The instructor asked him to match the environment of the published example, so he needs to know which Python and library versions it ran on.

The example is the Claude Cookbook guide "Retrieval augmented generation" (published July 2, 2024). Its recorded setup run used a Python 3.11 environment with these data manipulation and visualization libraries:

- pandas 2.0.3
- numpy 1.24.4
- matplotlib 3.7.2
- seaborn 0.12.2
- scikit-learn 1.5.1

These numbers come from the recorded pip output. The guide's install commands name no versions:

```
%pip install pandas
%pip install numpy
%pip install matplotlib
%pip install seaborn
%pip install -U scikit-learn
```

To match the recorded run, Lukas has to create a Python 3.11 environment and select the five listed versions himself. The guide also installs `anthropic` and `voyageai`.